**Q: Where does computer use actually work once a custom role grants it? Also, a friend's company has it and our Claude Enterprise org doesn't seem to.**

"Computer use (beta)" lets Claude see the screen and use the apps the user allows. The custom role capability gives access in three products:

- Chat and Cowork unified, the new experience that combines chat and Cowork
- Claude Code, in the Code tab in Claude Desktop and in the terminal on a Mac
- Claude Duet for Mac

The feature is in beta and is rolling out to organizations gradually, so another company may have it before yours does. It is a different capability from Computer access, which covers reaching a member's computer from scheduled tasks, Claude on the web, or Claude Mobile.